# Exercise Set: Ordering and Governing Claude API Cost Levers

A team's Claude API bill is too high, and four ideas are on the whiteboard: adopt a multi-model architecture, add prompt caching, set a budget on tasks, and move to a cheaper model.

**1. Which idea is worked first, and for how long does it stay?**

*Answer:* Prompt caching. It precedes every other lever and is left on permanently.

**2. Sort the four ideas into two groups and justify the order of the groups.**

*Answer:* Caching is a free win, a lever that lowers spend with no loss of output quality. The multi-model architecture, the budget and the model change are tradeoff levers, as effort would be. Tradeoffs go last because they alone pay for savings with quality.

**3. A developer offers to put `cache_control` markers "wherever the prompt looks long". What is the objection?**

*Answer:* Markers are how caching is configured, and their placement needs a method. It rests on the prefix-match invariant (the cacheable part is a prefix that stays byte-stable across requests), on classifying inputs by stability, and on established breakpoint patterns and anti-patterns. Length alone says nothing about whether content is stable.

**4. The team plans a baseline run and several validation passes, all of which call the model. Name two acceptable ways to authorize the spend.**

*Answer:* Ask for explicit approval before each run, stating its expected cost, or agree once on a measurement budget that covers the whole set.